The default rule of decision flips depending on which part of the bar exam a candidate is taking. California's essay subjects, the NY Law Exam and the Florida state essay call for the jurisdiction's rule. The MBE and MEE call for the majority or Uniform Bar Exam rule except where a question directs the candidate to state law, so the call of the question should be checked. This guidance forms the "On the bar exam" note used by `bar-prep-questions`, a Law Student plugin skill in Anthropic's claude-for-legal repository.